Samir owns a gym and wants assurance that the wages shown in his books match what actually went out to staff and contractors this month. He also wonders whether his choice of payroll provider matters.

In the month-end-prep skill of Anthropic's Small Business plugin, Gusto and QuickBooks Payroll are peers. Step 5a of the close reads the month's payroll totals from whichever of the two is connected and checks them against the ledger's payroll expense.

The cross-check adds three amounts:

- net pay
- employer taxes
- contractor wages

That sum is compared with the ledger's payroll expense lines for the month. In the skill's worked example, a difference is reported along with its cause, a payroll run dated 28 March that was posted to April.